**`history` after server-side compaction (Python)**

`history`, the list holding an agent's conversation, is fully replaced once a server-side compaction summary comes back from the Claude API. It then has two messages: an assistant message containing the compaction block (the summary), followed by the next user message.

```python
history = [
    {"role": "assistant", "content": summary.content},  # the block, as it came
    {"role": "user", "content": "Keep going with the task."},
]
```

`summary` is the response to the summary request. The block must stay unchanged, and later requests still need the beta header `compact-2026-09-04`, since the feature is in beta.